A script that needs an answer from Claude Code has no use for the interactive interface. It can supply its prompt on stdin, as in `echo "your question" | claude -p`, or as an argument, as in `claude -p "your question"`. Both `--continue` and `--resume <session-id>` can be combined with this approach, so `type notes.md | claude -p --continue` is valid on Windows. The flag that enables all of these forms is `-p`.